**I've run the browser actions Claude asked for. How do I send the outcome back?**

Put the results in a `user` message in your next Messages API request. For the browser use tool (`browser_toolset_20260801`), return one `tool_result` for each `tool_use` block that Claude sent. Each result carries a `tool_use_id` matching the `id` of its call and repeats `"toolset_name": "browser"`. Here is the reply to a single `read_page` call:

```json
{
  "role": "user",
  "content": [
    {
      "type": "tool_result",
      "tool_use_id": "toolu_01UvHU5cDyTZ2vXKf5wCkPqR",
      "toolset_name": "browser",
      "content": [
        { "type": "text", "text": "link \"Getting started\" [ref_2]" }
      ]
    }
  ]
}
```

When Claude made two calls in its turn, the message holds two results, each echoing `toolset_name`. An unanswered call causes the API to reject the request.